An existing directory is what the `directory` file store needs on a self-hosted Claude Managed Agents server, and its path goes in `files.store.directory.path` (`CMA_FILES__STORE__DIRECTORY__PATH`). The `gcs` store is pointed at a bucket by name, through `files.store.gcs.bucket` (`CMA_FILES__STORE__GCS__BUCKET`). The `azure` store takes two values: a storage account in `files.store.azure.account` (`CMA_FILES__STORE__AZURE__ACCOUNT`) and a container within that account in `files.store.azure.container` (`CMA_FILES__STORE__AZURE__CONTAINER`). The server supplies no default for any of these Files API locations, and each one is used only by its own `files.store.backend` value.